A developer reviewing links for his operations team notices that some contain `%20` and that commas sometimes appear plain. He wonders which characters need escaping and which must stay as they are.

The tres-ledger-link skill in the TRES Finance plugin for Claude Code sets the rule for TRES Finance ledger URLs. Every value is URL-encoded, so a space becomes `%20` and `Custom date` is written `Custom%20date`. Commas depend on their role. A comma inside a single value is encoded, while a comma between distinct items of a multi-select array filter stays literal, because there it is the delimiter that separates the items.

```
?dateType=Custom%20date&platforms=ethereum,bsc
```

In that query string the comma separates two platforms. The skill's checklist also forbids repeating the key, as in `?platforms=ethereum&platforms=bsc`.